# How to set up the Python Agent SDK for dynamic workflows

Dynamic workflows are a Claude Code feature in which Claude writes a JavaScript script that orchestrates many subagents in the background. You can launch one directly from Python, since the Claude Agent SDK bundles the Claude Code CLI that it drives and dynamic workflows live in that runtime.

**1. Confirm access.** The feature is available on all paid plans, with Anthropic API access, and on Amazon Bedrock, Google Cloud's Agent Platform and Microsoft Foundry.

**2. Install a recent SDK.** Dynamic workflows need Claude Code CLI v2.1.154 or later. Releases of `claude-agent-sdk` from 0.2.90 upward bundle a compatible CLI, so no separate CLI install is required. In a notebook:

```python
%pip install -U "claude-agent-sdk>=0.2.90" python-dotenv
```

**3. Restart the kernel if needed.** When the kernel had already imported an older SDK version before the upgrade, restart it so that Python loads the new one.

**4. Load your API key, pick the model and print the version.**

```python
from dotenv import load_dotenv
import claude_agent_sdk

load_dotenv()
MODEL = "claude-sonnet-5-5"
print(f"claude-agent-sdk {claude_agent_sdk.__version__}")
```

**5. Budget for the run.** The Claude Cookbook notebook "Orchestrate subagents at scale with dynamic workflows", published July 22, 2026, uses this setup to fact-check a draft investor update with `claude-sonnet-5-5`. Running it from start to finish costs roughly $2 to $4 in API usage. The bill is higher if a stage fails and the run retries. The notebook's workflow run prints its cost when it finishes.